On any list endpoint of the `ant` CLI for the Claude API, `--transform id --raw-output` emits one bare ID per line. Standard tools such as `head` and `xargs` can consume that output directly. The script below keeps the first agent's ID in `FIRST_AGENT`, then lists the versions of that agent:

```bash
FIRST_AGENT=$(ant beta:agents list --transform id --raw-output | head -1)

ant beta:agents:versions list --agent-id "$FIRST_AGENT" --format jsonl
```